The release checklist at a furniture rental company has a new line: put a safety check on the agent's "schedule pickup" function. The service hasn't had its dependencies refreshed in months, and the team wonders whether that matters. It does. In Claude Managed Agents (beta), that function is a custom tool, one the application runs itself, and the check is a permission policy. Older tool runners and environment workers can run calls that were denied, so a refused pickup could still be booked.

The order is fixed: update to the latest SDK version first, then add `permission_policy` to the tool's definition. Tool runners and environment workers act on each call's outcome in Python SDK 2.16.0, TypeScript SDK 1.16.0, Go SDK 2.17.0 and later versions, though the application still sends the confirmation for any call whose outcome is `ask`.